# Design note: operating an SDK MCP server in TypeScript

**Scope.** This note covers servers created with `createSdkMcpServer()` in the TypeScript Claude Agent SDK. Such a server, called an SDK MCP server, provides tools over MCP (Model Context Protocol) and runs in-process with the application.

**Every input schema must convert to JSON Schema.** A tool whose schema fails the conversion is dropped when the server lists its tools. The SDK emits a warning at that point, which under Node.js is a process warning with the code `CLAUDE_SDK_MCP_TOOL_SCHEMA_UNCONVERTIBLE`. Its opening text names both the tool and the server:

```text
Tool "<name>" on SDK MCP server "<server>" was left out of the server's tool list, because its input schema cannot be converted to JSON Schema
```

After that sentence comes the conversion error's message, when there is one, followed by what to check and change. An application that keeps these warnings visible can identify the faulty tool straight from the text.

**The SDK version changes the failure mode.** In releases earlier than v0.3.286, one unconvertible schema caused the whole tool listing to fail. This warning was not emitted, and Claude received none of the server's tools.

**Tool-call time can be set per server.** Passing `timeout` to `createSdkMcpServer()` sets the tool-call limit for that single server. The environment variable for how long a running MCP tool call may take is `MCP_TOOL_TIMEOUT`. The similarly named `MCP_TIMEOUT` does a different job, which is setting the connection timeout.